Kenji supplied a certificate and key while setting up the proxy for his company's Claude Code sessions, and setup stops with `the CA's key must be RSA`. He tries another pair and gets `lacks a subject key identifier` instead.

These are certificate authority (CA) errors from the self-hosted Agent Proxy, and they belong to a group with one fix. The group includes `not a CA`, `lacks a subject key identifier`, `omits CertSign`, `the CA's key must be RSA`, and `combined CA PEM`. For any of them, Kenji follows the procedure for replacing the Agent Proxy's serving CA, with one difference: he uses only the two new `interception-ca` files. While he works on it, the proxy and its rules stay in place.